Does a mostly cached request still count as a long prompt on a Claude model whose price depends on prompt length, such as Claude Haiku 5.5 with its 100,000-token threshold? It does, since the length includes cache reads and cache writes. A related question is whether the Batch API discount, long context pricing or data residency pricing still applies to cached tokens. Those modifiers apply together with the prompt caching multipliers, which stack with them.